**Should I strip thinking blocks before retrying a refused request?**

*I always clean out `thinking` blocks when switching Claude models. Same for a retry after a refusal, right?*

Not always, and in one case it breaks things. With server-side or client-side fallback, earlier `thinking` and `redacted_thinking` blocks are handled for you. If you write the retry yourself and send a credit token to redeem fallback credit, pass those blocks along unchanged, because removing them fails the token's match. In your own retry without a token, either choice is allowed, but keep the blocks when the fallback model can read them. Some models read Claude Haiku 5.5's blocks, for example. Leaving unreadable blocks in is harmless, as the Claude API drops them with no error and no charge.